One helper function builds every Claude request body for a real-estate listings site. It adds the serving geography next to the model name, at the top level, which is right for the site's Messages API calls. Now the developer wants to reuse the helper to create an agent in Claude Managed Agents with `POST /v1/agents`.

The helper needs a second branch. On the Messages API, `inference_geo` is a top-level request parameter. In Managed Agents it is always nested inside the `model` object and is never top-level:

```json
{
  "name": "Listing writer",
  "model": {"id": "claude-opus-5-6", "inference_geo": "us"}
}
```

The slip is easy to make because the agent object is otherwise flat: `name`, `model`, `system` and `tools` are all top-level fields. The nesting also holds for a per-session `model` override. Accepted values are `"us"` and `"global"`, and a model without geographic inference pinning returns a 400.